A `limited` cloud sandbox can pass its migration and still hold working Claude API keys. For example, a repository used by a Claude Managed Agents (beta) session may contain an `sk-ant-` key whose `anthropic-organization-id` matches the organization running the session. The migration steps leave that key alone, as they do keys from trusted organizations, so it doesn't cause a failure. The final step, "Check the result," looks only for listed calls and for other organizations' API keys. Your own and trusted organizations' keys need their own removal job afterward.